Asked to list every image a local experiment will pull, a developer at a ferry-timetable service finds two very long references and one short one.

They come from the Compose file of the MCP tunnels quickstart for Claude Platform (research preview), which lets Claude call a private MCP server. The two tunnel-stack containers, the proxy and `cloudflared`, are pinned by `@sha256:` digest. The sample server uses an ordinary tag and installs `mcp` when it starts:

```yaml
mcp-proxy:
  image: us-docker.pkg.dev/anthropic-public-registry/images/mcp-proxy@sha256:d243d30642d39857a0579e465cb3b9bf3ae7c1141e83143bb6856777a31467a5
cloudflared:
  image: cloudflare/cloudflared@sha256:0e56c13c7058fcef9c4f0e7d83372f82330548dbf8f8b366f3d8b506526d93b2
hello-mcp:
  image: python:3.13-slim
  command: sh -c "pip install --quiet mcp && python hello_server.py"
```

His inventory therefore reads: two digest-pinned images (`us-docker.pkg.dev/anthropic-public-registry/images/mcp-proxy` and `cloudflare/cloudflared`) and one tagged image, `python:3.13-slim`.